After a teammate edited the agent behind a veterinary clinic's supply-reorder report, the weekly output changed shape. The developer wants the scheduled job to stay on the revision that worked, while test runs follow the newest one.

The required `agent` field in Claude Managed Agents (beta header `managed-agents-2026-04-01`) covers both. It takes the same three shapes on CreateSession, which starts one run, and CreateDeployment, which fires runs on a schedule:

- A plain string such as `"agent_abc123"` is shorthand for the latest version.
- `{type: "agent", id, version}` selects a specific version.
- `{type: "agent_with_overrides", id, version?, ...}` overrides `model`, `system`, `tools`, `mcp_servers` or `skills` for the session.

So test sessions use the string, and the deployment pins a version:

```json
"agent": { "type": "agent", "id": "agent_abc123", "version": 4 }
```